**Q: I run paid ads and our sales team closes deals in a CRM. Is there a Claude plugin that can tell me which campaigns actually led to those deals?**

Yes, Windsor.ai for CRM & Pipeline is built for that question. It is a plugin listed in the Claude marketplace, and it connects three kinds of data to Claude through Windsor.ai: your CRM (the customer relationship management system where contacts and deals are kept), your ad accounts, and Google Analytics 4. With those connected, you can see which campaigns your deals came from. The plugin's reports include cost per won deal by campaign and closed-won revenue against ad spend per channel.